Keep the old key valid at the service for a few minutes after sending its replacement to Claude Tag. Claude picks up the new value within about a minute, so it may still be sending the previous one right after the update. A billing API key, for example, is revoked at the billing service only once those minutes have passed. This timing applies to rotating a credential's secret through the Claude Tag API, which Claude Enterprise organizations can use in beta.